**Keeping domain knowledge apart from working notes**

Domain knowledge that many sessions consult should stay unchanged, whereas each session's own notes must be writable. Claude Managed Agents handles this with separate memory stores (beta, persistent collections of text documents): one shared `read_only` store for standards, conventions, or domain knowledge, and one `read_write` store per session. The same reasoning applies whenever ownership or access rules differ between parts of memory. That layout uses two attachments, well within the limit of 8 memory stores per session.